An instructor building a flashcard app for a coding bootcamp is writing a deck about Claude Platform. One card asks how the basic prompt-and-reply interface is rated under HIPAA. His first draft of the answer borrows a caveat from a neighboring card, and he isn't sure that it belongs there.

The interface on the card is the Claude Messages API, served at `/v1/messages`. Its HIPAA data handling status is "Eligible", meaning that it is eligible for HIPAA readiness, and no additional details are listed for that status.

The borrowed caveat, "restrictions apply to Covered Models", is attached to a different status: the Messages API's eligibility for zero data retention. The instructor keeps it on the zero data retention card. On the HIPAA card, the answer becomes: "Eligible for HIPAA readiness; no further details listed."